A marketer at a footwear brand has one line to offer: "a 30-second ad for our running shoes, energetic, for Instagram." She wants to see where it is heading before anything gets made. Runway Agent accepts a brief that simple. If anything is unclear, Claude asks questions and suggests directions. It then picks the right skill, a set of best practices written by Runway's Technical Artists; here the skill is product hero, which shapes the structure, shots and pacing. Claude shows her the plan before production starts. The skill tells Claude which of the agent's 60+ media models, Runway's own among them, and which prompting approaches get the best results for each shot. Claude reviews the results against the skill's quality bar and regenerates anything that falls short.